Checking a pull request for SQL injection risks, XSS vulnerabilities, authentication bypasses and exposed secrets or credentials, with each finding rated Critical/High/Medium/Low, can be requested in a single workflow prompt. The opening line identifies the target dynamically by filling in the PR number and the repository name:

```yaml
prompt: |
  Analyze PR #${{ github.event.pull_request.number }} in ${{ github.repository }} for security vulnerabilities.
```

The focus list and the request for severity ratings follow that line. This is the example of a custom prompt template given in the documentation for Claude Code Action (`anthropics/claude-code-action@v1`).